With five minutes left before a call, a startup founder wants to try a new legal tool today and tune it on a quieter afternoon. The cold-start interview of the privacy-legal plugin (anthropics/claude-for-legal) offers two paths.

The 2-minute quick setup captures the user's role, which side of a data processing agreement (DPA) they sit on (processor, controller or both), and their primary jurisdictions, with sensible defaults everywhere else. The 15-minute full setup adds DPA playbook positions for both the processor and controller side, the template structure for privacy impact assessments (PIAs) taken from a reference PIA, the full regulatory footprint, and processing-activity seeds.

The founder can pick quick now, because the interview's preamble says a quick setup can be upgraded at any time:

```
/cold-start-interview --full
```